A support team lead tries to fetch everything assigned to one agent by naming only that agent, and he can't tell why that alone isn't an acceptable request.

Asana's `GET /tasks` endpoint needs a scope, according to the asana-api skill's reference in anthropics/claude-tag-plugins. It requires `project`, or `tag`, or `section`, or `assignee` together with `workspace`. An assignee on its own does not meet that rule, so he must add the workspace. Optional parameters are `completed_since`, `modified_since` and `opt_fields`, the last of which names extra fields to return.

```
GET /tasks?assignee=USER_GID&workspace=WORKSPACE_GID&opt_fields=name,due_on
```

The asana-api skill also ships a script, `scripts/asana_tasks.sh`, that drives this endpoint.